**Q: Does the international-expansion skill come with a built-in table of notice periods, benefits and so on for each country?**

It does not. Step 4 of the international-expansion skill in Anthropic's employment-legal plugin produces a structured briefing request for outside counsel instead of drawing on a stored country reference table. The skill's reasoning is that substantive local law, such as termination protections, notice periods, statutory benefits and works-council obligations, varies by country, by role and headcount, and by industry, and changes frequently. Claude is instructed: "Treat every country as a country that requires verification — do not rely on the skill's own knowledge."